**Q: We have a mixed fleet. I pushed `CLAUDE_CODE_PROCESS_WRAPPER` to our Windows laptops and Claude Code runs without errors, so can I mark them as done?**

No. Claude Code ignores `CLAUDE_CODE_PROCESS_WRAPPER` on Windows. The variable routes Claude Code's processes through a corporate launcher, and the launcher contract depends on `exec`, which Windows doesn't support.

A Windows machine with the variable set runs every process unwrapped and keeps working, which is why you saw no errors. The only signal is a warning in the debug log. If your launcher policy covers Windows, the variable doesn't satisfy it there, so count those laptops as unwrapped when you plan the rollout.